**How to request an Excel file from your own data with the `xlsx` Skill (Python)**

These steps follow the Claude Cookbook notebook "Claude Skills for financial applications" (October 15, 2025), which needs Anthropic SDK 2.0.0 or later and a configured Anthropic API key. A Skill lets Claude generate a specific file type.

**1. Choose the skill ID.** Anthropic's document Skills used in the notebook are `xlsx` (Excel workbooks), `pptx` (PowerPoint presentations) and `pdf` (PDF documents).

**2. Describe the Skill.** Write an object with three keys, `type`, `skill_id` and `version`, and put it inside a list. All three document Skills take `"type": "anthropic"` and `"version": "latest"`.

**3. Put the data in the prompt.** Trim every record to the fields the workbook needs, then serialize the result with `json.dumps(..., indent=2)` inside an f-string.

**4. Call the helper.** `create_skills_message` is the notebook's own helper function. It takes the client, the prompt, the skills list and a `prefix`, and it returns two values: the API response and a list of file download results.

```python
fields = ["quarter", "revenue", "gross_margin", "customer_count", "churn_rate"]
rows = [
    {k: v for k, v in q.items() if k in fields}
    for q in quarterly_metrics["quarters"]
]

excel_pipeline_prompt = f"""
Create a quarterly business metrics Excel file:
Sheet 1 - "Quarterly KPIs":
Create a table with these quarterly metrics for 2024:
{json.dumps(rows, indent=2)}
"""

excel_response, excel_results = create_skills_message(
    client,
    excel_pipeline_prompt,
    [{"type": "anthropic", "skill_id": "xlsx", "version": "latest"}],
    prefix="pipeline_1_metrics_",
    show_token_usage=False,
)
```

Here `client` is an `Anthropic` client and `quarterly_metrics` is the notebook's loaded sample data. To get slides or a report, change `skill_id` to `pptx` or `pdf` and write a prompt for that format.